**Availability of visual and interactive content in Claude**

Visual responses and interactive content in the Claude apps are available to all Claude users. One group has an extra requirement: the data display widgets, which are the visual weather display and the recipe cards, work only when web search is enabled. Data display content also needs an active internet connection, and connectivity issues may affect it. On Claude for iOS and Android, weather and recipe information appears as text rather than as a visual widget.